Changing a Claude API agent that is managed as code starts with editing the file that defines it. Rerunning the CLI command then produces a plan with an update, so the existing agent is changed and no second one is made. This relies on the initial setup: the resource was described in a file, the plan was approved, and the generated `claude-lock.json` was committed. The command behind both the first and later runs is `ant apply`, in `ant` CLI 1.30.0 and up.